**Q: Paid plan, code execution on, pasted a huge document as my opening message. Claude still gave me a length error. Fixes?**

Claude's automatic summarization, available on paid plans with code execution enabled, condenses earlier messages as context limits are approached, but a length limit error can still occur in rare cases. A very large first message is one of them. You have four options:

- Split the content into smaller chunks and process each one separately.
- Summarize the material or pull out the key sections before sending it to Claude.
- Use Claude first to identify which portions of the content are most relevant.
- Start a new conversation.